`x-should-retry` is a response header that most Anthropic Go SDK methods, such as `client.Messages.New()`, follow in place of the status code when deciding on a retry. Restricted create methods like `client.Beta.Agents.New()` are an exception: even with the value `true`, they return any error other than a 429 or a failure to connect. After a server error, or a connection that dropped or timed out once the request was sent, the Claude API might already have created the resource. Look for it before calling the method a second time.